The asset-comps synthesis phase in the `anthropics/life-sciences` repository holds that only a head-to-head trial supports a statement that one drug outperforms another. When the figures in a competitive map come from separate trials, the map has to say so. It must also name the differences that matter, namely population, prior therapy, endpoint definition and length of follow-up, and it must not rank the drugs on those figures.